**I assumed my instructions and memory came over automatically when Claude Desktop moved to Claude Enterprise, but they're not there.**

Those need a few clicks from you. After the migration from your cloud provider, go to **Settings > Privacy > Import** in Claude Desktop and do the following:

- Click **Add instructions** for each set of instructions listed.
- Click **Add to memory** repeatedly until **Notes from Cowork** disappears. Memory must be on for this.
- Click **Import…** if a skill is missing from **Plugins** or **Customize > Skills**, whichever your sidebar shows.

Claude may leave out notes about how it should respond, so add those to your instructions yourself. Avoid the **Remove** button on that page, which deletes your migrated chats, sessions, and projects.